The Creative Value Lens is the first analytical tool introduced in the Claude Academy course "AI Fluency for creative work". It identifies three kinds of value produced by creative work: Creative Expression, Human Connection, and Distinctiveness. The course looks at each dimension, at the ways they interact, and at how authenticity relates to the value of creative work.